**I figured `setMcpPermissionModeOverride()` would let me loosen things for a server I trust, so that its tools stop prompting. I set it and nothing changed. Is it broken?**

It is working as designed, because the method only tightens. In the TypeScript Agent SDK, an override set with the `Query` method `setMcpPermissionModeOverride()` takes effect only while the session is in a mode that skips per-action prompts, which means `bypassPermissions` or `auto`. In any other session mode Claude Code ignores the override, so it can never widen what the session allows.

Its purpose is the reverse of yours: a session that skips prompts in general, with one MCP server's tools still reviewed. The method requires TypeScript SDK v0.3.187 or later and streaming input mode.